**`action_instances` message**

`action_instances` is the WebSocket message type that the server uses to deliver agent-generated actions in the Actions Specification (v2) of the Claude Agent SDK email-agent demo. An action instance is an action template that the agent has filled in with precise parameters during a conversation. The message flows from server to client. It holds the instances in a field named `actions` and includes a `sessionId` string. Its TypeScript shape is:

```typescript
{
  type: "action_instances",
  actions: ActionInstance[],
  sessionId: string
}
```